A Claude Code launch that halts over its tool list may have that list spread across several values. Version 2.1.333, dated November 30, 2026, began refusing to start on some lists written that way, though not on all of them. The fix is to pack every tool name into one value, as in this example:

```
claude --allowedTools "Read,Edit,Write"
```

The two flags affected by the change were `--allowedTools` and `--tools`.